A platform engineer at an energy company liked to route every AI workload through the company's existing cloud account so that it all ran in one place. He spent an afternoon hunting for a way to point the Claude Science desktop app at that account.

No such option exists. Inference through a third-party cloud platform, or through an organization's own cloud tenancy, isn't available for the Claude Science desktop app. Even when Claude Science runs on a Linux server or virtual machine the company controls, Claude's inference runs on Anthropic's service. Enterprise Frontier Safeguards aren't available for the desktop app either, so he should leave those out of any plan for it.

Access to the standalone app ended on December 16, 2026 (January 8, 2027 for Enterprise), and Claude Science is now in Claude.